An expense-approval app shows managers a list of actions that an agent wants to take, with an "Approve all" button. The button bundles every approval and the manager's comment into one request. Since the move to a self-hosted Claude Managed Agents server, that request returns a `400` error.

Each approval is a `user.tool_confirmation` event, and a self-hosted server requires each one to arrive in its own request. Sending a confirmation together with another confirmation, a message, or a tool result returns `400`.

The developer changes the button to send one request per confirmation, so three approvals become three requests, and the comment goes separately. One exception applies: sessions with async tools aren't subject to this limit.